**Q: We migrated from the `coordinator` type, which never ran workflows. If I say nothing about workflows in the new Claude Managed Agents block, it stays that way, right?**

That assumption no longer holds. The older `coordinator` type can't start workflow runs, but on `multiagent_20261001` (beta) dynamic workflows are on unless you set `workflows` to `{"type": "disabled"}`. Omitting the member leaves them running.

State the choice explicitly. Normally you write `"workflows": {"type": "enabled"}` and add a `system` prompt line saying when to start a run, such as "For a change across many files, start a workflow run that reviews them in parallel." The session should then have a budget. The exceptions are when workflows are unwanted or the agent's cost has to be kept down; in those cases use `"workflows": {"type": "disabled"}`.